Nadia, a new operations analyst, has heard that coworkers build useful interactive pages with Claude, but a blank conversation gives her no idea where to begin. She has been asking people one by one to show her what they made.

Explore is a quicker way to look. It is a beta page, on the web and in the Claude desktop app, where coworkers browse shared artifacts, the pages Claude builds beside a conversation. On Team and Enterprise plans, artifacts shared with everyone in an organization may appear there. If Explore is available in Nadia's region and organization, she can browse it for ideas and make her own version of an artifact she likes.

Availability is the condition to check, since it depends on both region and organization. Without it, she can still describe her task to Claude and ask to be interviewed.